# Reference Sheet: PDF Tools Capabilities by Output

Listed in the Claude marketplace, PDF Tools makes Claude Desktop a workstation for PDFs already on the user's computer. It covers reading and searching in an interactive viewer, filling and signing forms, extracting text and data, and merging, splitting and comparing documents, all through local file operations. Several of its tools can be sorted by what they produce.

**Reorganized PDFs**
- `merge_pdfs` combines multiple PDFs into one document.
- `split_pdf` divides a PDF either by exact page ranges or at regular intervals.
- `rotate_pdf_pages` turns pages. Pages can also be reordered, and a full page plan can be applied in one pass.

**Filled PDFs**
- `bulk_fill_from_csv` takes CSV data and fills many PDFs from it.
- `validate_pdf` is the package's validation tool. Required fields can be validated before a form is submitted.

**CSV**
- `extract_to_csv` pulls structured data out of PDFs into CSV form.

**Markdown**
- `convert_pdf_to_markdown` applies to supported born-digital page ranges. Its Markdown is deterministic and makes coverage gaps explicit.

**PNG images**
- `render_pdf_page` renders a full page, and `render_pdf_region` renders a bounded part of one. These images are meant for the vision of the host application or model, on scanned or image-heavy documents.

CSV appears on both sides of this list, as input for bulk filling and as output from extraction. Markdown and PNG address different material: the first is for supported born-digital pages, and the second is for scanned or image-heavy ones.